**Search with no Claude Desktop setting**

An organization that runs Claude Desktop on third-party (3P) against the Anthropic API, Claude Platform on AWS, Claude Models on Google Cloud (Anthropic managed), Google Cloud's Agent Platform, or either Microsoft Foundry hosting option can have web search without changing a Claude Desktop setting. The search executes at the inference provider instead of in the desktop app, so the only setup is whatever that provider itself requires. This option is called provider-native search, and the tool behind it is the server-side Web Search tool.